If switching scenarios in a discounted cash flow (DCF) spreadsheet leaves the consolidation column unchanged, the checks center on the case selector, the cell that chooses the scenario. Its value should be 1, 2, or 3. The INDEX/OFFSET formulas should point to the right row range and to the selector cell, and the selector should be referenced absolutely, as in `$B$6`. These steps are listed under "Case Selector Not Working" in the DCF Model Troubleshooting Guide of the dcf-model skill in Anthropic's anthropics/financial-services repository.